**Migration to Claude Sonnet 5.6: changes that raise no error**

A migration to Claude Sonnet 5.6 on the Messages API includes changes that no failed request will reveal. For applications coming from Claude Sonnet 5.5, Claude Sonnet 5 or Claude Sonnet 4.6, the default effort level falls from `high` to `medium`. Token counts can differ from those of the previous model. The API can also drop thinking blocks, which hold the model's reasoning, when a conversation changes models or accounts. Each of these can alter an application's behavior while every request succeeds.